**Subscription or usage credits: who pays for long-context tokens**

Tokens from a 1M-window Claude Code session are charged to usage credits when your plan grants that window only by way of credits; Sonnet 4.6 on any subscription plan is such a case. If the window is instead part of what the plan includes, like Opus 4.6 on Enterprise, the subscription continues to cover the usage. These are the two billing paths on subscriptions for the feature called extended context.